Some APIs put ":" in their paths, for example in `resource:action` method names, and the Claude Tag Custom Gateway sample (anthropics/claude-tag-wif-gateway-sample) rejects that character by default. Allowing it exposes the deployment to path traversal on any upstream server that strips a colon suffix, so the change is appropriate only where no server of that kind can be behind the gateway. To make it, take `":"` out of the rejection list in the function `sanitize_downstream_path`, which lives in `gateway/main.py`.